**Q: I expected fast mode in my agent session but it doesn't seem to be on. Can my TypeScript app find out why, or do I have to guess?**

You don't have to guess. In the TypeScript Agent SDK, the system initialization message (`SDKSystemMessage`, with `type: "system"` and `subtype: "init"`) has two optional fields for this. `fast_mode_state` reports the fast mode state of the session. If something is blocking fast mode, `fast_mode_disabled_reason` names the check responsible for the block.

```typescript
if (message.type === "system" && message.subtype === "init") {
  console.log(message.fast_mode_state);
  console.log(message.fast_mode_disabled_reason);
}
```

Mind the version: `fast_mode_disabled_reason` needs Claude Code v2.1.219 or later. On an older CLI, a missing reason doesn't tell you that nothing blocked fast mode.